An install credential sat in a shared chat channel for two days at a translation agency before an Owner revoked it. It was the setup token for the agency's MCP tunnel in Claude Enterprise, which connects Claude to a terminology database. The team wonders whether revoking it undid anything that someone may have done with it.

It did not. A setup token's holder can add a certificate authority (CA) to the tunnel, and revoking the token leaves any such CA in place. That is why revocation comes with a check, done once for each setup token: print the CA fingerprint of every install of the tunnel, then ask the Owner to compare those fingerprints with **Certificates** on the tunnel's page.

If the agency sends traffic through an HTTP forward proxy, nobody should expect that proxy's CA to appear among them.